Reviewing a draft article about Anthropic's AI Fluency Index (February 2026), a technology editor sees the sentence "a Claude model labeled the chats" and asks the writer to be specific. Two models did two different jobs in that analysis of Claude.ai conversations. Claude Sonnet 4 handled behavioral classification, which meant deciding whether each of the 11 AI fluency behaviors was present or absent in a conversation. Claude Haiku 3.5 handled language detection. The corrected sentence should read along these lines: the study ran 11 binary classifiers, one per behavioral indicator, using Claude Sonnet 4 to classify behaviors and Claude Haiku 3.5 to detect language. Swapping the two names, or crediting one model with both tasks, would misdescribe the method.